Ingrid runs Claude Code cloud sessions on a large server in her research lab and notices that each runner process handles only one session at a time. She would like one process to take several at once.

The Claude Code self-hosted runner (public beta on Team and Enterprise plans) has `--capacity <n>` for this purpose. It sets the maximum number of concurrent sessions that the runner handles, and its default is `1`. No environment variable matches it, so Ingrid has to pass it on the command line:

```bash
claude self-hosted-runner --environment-secret-file /etc/runner/secret --capacity 4
```

Two conditions apply. Every session on that runner belongs to the same locked owner, so the extra slots don't mix owners. Ingrid should also give every runner in the environment the same capacity value.